**My results spreadsheet has a pass/fail column for quality. Enough for a Claude API latency comparison?**

Add a third value. A configuration in a measured latency search (many speed changes weighed on an eval) can clear the quality bar, miss it, or be undecided. When a point estimate lands within the noise of the bar, where noise is the gap between two identical baseline runs, you give no verdict yet, and this holds whether it landed slightly above or slightly below. The configuration gets another pass over the tasks first. If that pass moves it outside the noise, call it. If it is still inside the noise, the report lists it as undecided.